Before recommending a tool to colleagues, the librarian at a trade association likes to know what it is made of and which outside service it reaches. A colleague has asked him about adding European legal lookup to Claude, and he wants a short inventory to send back.

The plugin in question is VeriActa, and its Claude marketplace listing names two items under "What's included". The first, written Veriacta with a capital V, is a connector, meaning the part that links to a service. It connects to veriacta.ai. The second, written veriacta in lowercase, is for answering questions about the law of European countries and of the EU.

His reply can therefore be brief: two components, one connection to veriacta.ai, and one part for legal questions. The listing is at claude.com/marketplace/plugins/veriacta.